**Casting TRES amounts before computing deltas**

Subtracting a DeBank amount from a TRES Finance amount, or multiplying by a price, needs a number, yet TRES returns its `amount` field as a string. The fix is to convert it first, every time:

```python
tres_amount = float(amount)
delta_fiat = abs(tres_amount - debank_amount) * price
```

Casting with `float()` ahead of all arithmetic is a standing instruction to Claude in tres-asset-balance-validation, a skill of the TRES Finance plugin for Claude Code.